**Good candidates for an MCP toolset in Claude Managed Agents**

MCP toolsets point a Claude Managed Agents agent at an external server that implements the Model Context Protocol (MCP), and public SaaS APIs suit them well. The vast majority of these APIs either already have an MCP server or can be wrapped in one in an afternoon. GitHub, Slack, Linear, Stripe, Notion, Salesforce and Asana are examples, and any of them is a good MCP candidate.